**Which gateways see every beta value from Claude Code**

Two of Claude Code's three gateway connection methods receive a reduced list of `anthropic-beta` values, limited to those Amazon Bedrock and Google Cloud's Agent Platform accept: the Amazon Bedrock or Agent Platform format, and sign-in to a Claude apps gateway. The remaining method, the Anthropic Messages format, receives the complete list. A developer on that format who doesn't want the full set sent can set the variable `CLAUDE_CODE_DISABLE_EXPERIMENTAL_BETAS`.